A design studio pays for Claude with the founder's card, so each invoice shows her personal name. The studio's bookkeeper would like the business name printed there and has been writing it on copies by hand.

On a Claude Team plan purchased directly on the web, the name and address on an invoice come from the organization's payment method at the time the invoice was issued. That explains why the founder's name appears.

An owner can change the displayed name. In Organization settings > Billing, while adding or updating the payment method, the owner checks "Use a different name on invoices." The change affects future invoices only. Invoices that were already issued keep the founder's name, since Anthropic can't edit or reissue them, so the studio should make the update before its next charge.